The cost limit per task sets how far the total cost of one task may rise during Claude API latency work. Once it has been chosen, a paid lever (a speedup that costs money, such as fast mode or hedged requests) is assessed by stating its price and whether it fits, with no further question asked. If nobody chose a limit, the default is no extra cost. Levers that exceed the limit stay on the list with their price, marked "above your cost limit", and the label says when the limit is only the default.